**Q: Am I right that Anthropic took Code w/ Claude to Europe, and that it ran for more than one day?**

Yes. Anthropic brought its Code w/ Claude event to Europe with Code w/ Claude London 2026, and the event lasted two days. It gathered builders, developers and founders for a program of keynotes, breakout sessions and workshops with the teams building Claude. Anthropic's recap of the event, titled "Code w/ Claude London 2026: Rethinking how we build," was dated May 26, 2026, and described the event as having taken place in London that week.